**Q: If our organization runs out of money for Claude's PR reviews, how would I notice? I figured the check would simply go to "declined" every time.**

The check isn't the dependable signal. A check run titled **Code review declined** shows up in only some of these cases. What to look for is a comment: when your organization's budget can't cover a review, Code Review skips the review and Claude posts on the pull request with text that begins "⚠️ Code review skipped".

Read the rest of that comment, because its wording gives the reason. It can point to the monthly spend limit for Code Review, the repository's monthly spend limit, exhausted usage credits or the organization's overall monthly limit, or a remaining amount below the expected cost of one review.